**Q: Which custom role permissions open the Plugins & skills, Connectors, and Directory pages in Claude Enterprise? And can a view-only person approve publish requests?**

On Claude Enterprise plans, these organization settings pages map to admin permissions as follows:

| Page | Required permission |
|---|---|
| Plugins & skills | Libraries (View or Manage) |
| Connectors | Libraries (View or Manage) |
| Directory | Directory management (Manage) |

A view-only member can't approve publish requests. With Libraries at View, the Plugins & skills page is read-only: there's no Add menu, no availability settings, and no approving or denying publish requests. Directory management has no View level. Libraries at Manage also includes directory management.